# Decision guide: shaping a brief for the deal lead

The `deal-team-summary` skill, part of the corporate-legal plugin in Anthropic's anthropics/claude-for-legal repository, assumes a deal lead will not read 200 diligence findings. The lead wants what is material, what changed since the last brief and what needs a decision, so the skill compresses findings to the reader's level. These questions show how it shapes the result.

**Is this a recurring brief?** If so, changes go first: new findings, severity upgrades or downgrades, resolved findings such as a consent obtained, and coverage movement. The skill holds that deal leads value movement over state, which makes "2 new yellows, 3 resolved" more useful than "Still 12 yellows".

**Is the reader the deal lead?** Then the exec-tier content is extended with open issues by category, listed as red and yellow one-liners that link to the full findings. A progress table follows:

```markdown
| Category | Docs reviewed | Coverage | Reds | Yellows | Status |
|---|---|---|---|---|---|
| [name] | [N/M] | [%] | [N] | [N] | [Complete / In progress / Blocked] |
```

Gaps and follow-ups list outstanding supplemental requests and questions to management, and "Next 72 hours" covers upcoming reviews and scheduled briefings.

**Is the reader the working team?** The structure stays, but each finding gets its full house-format block in place of a one-liner.

**How does the brief end?** It closes with a next-steps decision tree fitted to that brief. The defaults (draft the X, escalate, get more facts, watch and wait, something else) can be adapted, and the lawyer makes the choice.